# Design note: the agent helper in Claude Desktop with Claude for Government

Claude Desktop downloads a component called the agent helper from `downloads.claude.ai`. The helper contains the Claude Code that runs Chat, Cowork, and Code. On devices connected to Claude for Government, it can fail in three distinct ways.

**It couldn't be downloaded.** When the app can't obtain a complete, verified copy of the helper or of the Cowork workspace from `downloads.claude.ai`, users see **Couldn't download Claude's workspace** or **Failed to start Claude's workspace** with a download error, or a session stops with **Couldn't download Claude Code** or **Couldn't install Claude Code**. In Chat and Cowork before Claude Desktop 6.6395.0, the text is "Host Claude Code binary not available". The Claude Desktop documentation covers the fix under *Cowork workspace or Claude CLI fails to download*.

**It is too old.** If the app is out of date or hasn't fetched its new helper, the helper can be older than Claude for Government accepts in Code. The message is **This version of Claude Desktop is too old for the Code tab**, and Chat and Cowork aren't affected. Update the app, allow `downloads.claude.ai`, then restart the app.

**It is too new.** An app update can bring a Claude Code that exceeds `requiredMaximumVersion`, the version ceiling in the device's Claude Code managed settings. Because the helper runs all three products, Chat conversations, Cowork tasks, and Code sessions can each fail to start. The app shows **Claude Code crashed**, **Claude Code couldn't start** (in Chat and Cowork from Claude Desktop 5.1231.0), or **Managed settings kept Claude Code from starting**, and the app's `main.log` says Claude Code "is newer than the maximum version allowed by your organization". Raise or remove `requiredMaximumVersion` in those settings on the device.